Suppose a tool for a Claude Enterprise tenant needs organization names, types, roles, and groups, the settings in effect for organizations under the parent, and Security posture (current results for most security controls plus the attestations shown in the response). The Compliance API scope for all of that is `read:compliance_org_data`. If the tool must also list users or see who belongs to each group, its Compliance Access Key needs `read:compliance_user_data` as well.